Experimental features and new model capabilities on Claude Platform are reachable before they join the standard API. Cloud sandboxes for Claude Managed Agents, the Linux containers that host agent sessions, are an example of a feature at that stage. The means of access is a beta header, and for Managed Agents cloud environments the required value is `managed-agents-2026-04-01`.